A developer at a property management firm uses Claude to pull the main complaint out of tenant emails. Her test script compares each answer with the sentence she wrote herself, and it fails nearly everything. "Heating has been broken for a week" doesn't match "No heat for seven days," though both are right.

A field like this belongs with an LLM judge, a second model that checks an answer and decides whether it's right. In an eval, a test that models take on realistic inputs with expected answers, code can't tell whether two different sentences name the same thing. Claude Academy's example eval for the fictional consultancy Meridian splits the work this way: code checks `project_id` and `schedule_status` by exact match, and the judge takes `top_risk`, which is a sentence. Her unit numbers stay with code, and the complaint sentence goes to the judge.